Ingrid owns her company's GitHub organization and restricts access to a list of approved network addresses. A developer forwards her what Claude Code printed when he ran `/autofix-pr`, a command that starts a cloud session:

```text
Your GitHub organization has an IP allowlist that is blocking Claude. Add Claude's IP ranges to your GitHub allowlist.
```

Claude Code checks Claude's access to the repository on GitHub before creating the session. GitHub refused because of the IP allow list, so Claude Code stopped. The developer was right to ask Ingrid: the fix is for an owner of the GitHub organization or enterprise to allow Anthropic's outbound IP addresses. After she makes that change, the developer runs the command again.